For months, Ingrid asked Claude short questions about grant wording for her nonprofit and rarely thought about limits. This week she began handing over whole jobs, such as reading past applications and drafting a new one, and she's running out of usage much sooner. The cause is the kind of work. These jobs run in Claude Cowork, where she describes an outcome and Claude goes through the steps, such as reading files, using connectors and creating documents. A task with many steps draws more of her usage than a quick question does, so she can reach her limits quickly. Ingrid can see where she stands by opening **Settings > Usage** at claude.ai/settings/usage.